**Resuming a turn that ends early with the Anthropic Java SDK**

When a turn stops before it is finished, the Anthropic Java SDK offers two resumption features, both introduced on 2026-12-22 in version 3.27.0. In threads, a turn can be resumed from its token. On the client side, an interceptor does the resuming of a turn that stops early, and its class name is `BetaAutoResumeInterceptor`.